One root instruction file tends to fail in one of two ways in a large codebase. It can expand to hold the conventions of every subsystem, so context goes to guidance the current task does not need. Or it can remain so general that it offers little help. Claude Code avoids both outcomes when a root file sets repository-wide rules and each subdirectory adds its own, an arrangement built from per-directory CLAUDE.md files.